**The `production_day` rule for cross-midnight shifts**

The `production_day` attribution rule, used by the `daily-production-report` skill in Anthropic's Claude for Manufacturing plugin, decides which day a shift belongs to when it starts on one calendar day and ends on the next, as happens in a three-shift plant. It is configured per site to one of two conventions: the day the shift started or the day it ended. The report states which convention is in use. A wrong attribution moves a whole shift of output to the wrong day.